**Q: If a Claude API feature has to keep something around briefly to work, how would I spot that in the eligibility ratings?**

Look for "Yes (qualified)", the value that sits between "Yes" and "No" in Anthropic's feature eligibility tables for Legacy ZDR (legacy zero data retention), EFS ZDR (Enterprise Frontier Safeguards, in beta) and HIPAA readiness. It tells you that your prompts and Claude's outputs are not stored, and that a bounded technical artifact is retained for a short time because the feature needs it to function.

To see what the artifact is, read the Details column in that feature's row. Anthropic's general retention commitments govern these features, including purging retained data on the shortest practical time to live.